**After you change a project tag**

You edit a project's tag, run a Usage and Cost Analytics API report (beta, header `analytics-usage-cost-2026-08-24`), and see the earlier value or no value. With a recent change, look at the report again later. Keep in mind that usage from a time when the project had no value for the tag, as with an upgraded project whose tags weren't copied, is held in a row with a project ID and no tag value.